Every run shows green on the dashboard of an EV-charging network's analytics assistant, since the developer marks a run successful when `return_code` is 0. Yet some usage reports come back empty.

The assistant relies on programmatic tool calling, where Claude's code calls your tools in a code execution container (`code_execution_20260120` or later). When a tool result takes longer than about 4 minutes, the call times out. In the documented example, the response still holds a regular result block:

```json
{
  "type": "code_execution_tool_result",
  "tool_use_id": "srvtoolu_abc123",
  "content": {
    "type": "code_execution_result",
    "stdout": "",
    "stderr": "TimeoutError: Calling tool ['query_database'] timed out (no response after 270s).",
    "return_code": 0,
    "content": []
  }
}
```

Here `return_code` is 0 and `stdout` is empty. Only `stderr` shows the `TimeoutError` and names the tool, so the dashboard needs to read `stderr` as well.